**The effect of $8,500 of hidden tooling**

Suppose a supplier buries $8,500 of tooling in its unit price at 1,000 pieces. That supplier looks expensive at 1,000 and cheap at 10,000, and the buyer cannot tell why. This is the illustration behind a rule in `bid-comparability.md`, a reference of the supplier-quote-request skill in Claude for Manufacturing: bids must show tooling and non-recurring engineering (NRE) as their own charges, always kept out of the per-piece figure.